A workflow that needs its own Claude Code executable in GitHub Actions names it in `path_to_claude_code_executable`; if the value contains no slash, the lookup is limited to `PATH`. For a custom Bun executable there is `path_to_bun_executable`. Projects with lock files can cache their Node.js dependencies through `use_node_cache`, which is `'false'` unless changed. All three are optional inputs of the Claude Code Base Action, `anthropics/claude-code-base-action`.